**A version number of 5 does not settle the question**

Claude Fable 5 and Claude Mythos 5 accept appended system-level context in Claude Managed Agents (beta), yet Claude Sonnet 5 does not, so the family matters as much as the number. Sonnet support begins at Claude Sonnet 5.5 and Opus support begins at Claude Opus 4.8, each including later versions. Claude Haiku 5.5 qualifies, as do the 5.1 and 5.2 versions of both Claude Fable and Claude Mythos. The feature in question is the `system.message` event, and only the agent's primary model is checked.